Keeping Claude silent in a Terraform-managed Slack channel or workspace takes an explicit line, because a stored `false` is cleared when the Claude Tag resource doesn't declare it. Claude then comes on unless it inherits `false`, and it is on whenever no settings level sets the value. The reverse happens too: a cleared `true` leaves Claude off if `false` is inherited. The setting is `enabled`, and `enabled = false` keeps Claude off. Only Claude Enterprise organizations can use the beta Claude Tag API.